**Briefing: how the Zoom Rooms API divides its operations**

The Zoom Rooms API inventory kept in the partner-built Zoom plugin (repository anthropics/knowledge-work-plugins) counts 121 endpoint operations on 70 path templates. A tag is a named group of operations, and there are 10 of them, of very uneven size.

Three tags hold most of the API: Workspaces with 33 operations, Zoom Rooms Content with 31 and Zoom Rooms with 20. Zoom Rooms Location follows with 10, then Zoom Rooms Calendar and Zoom Rooms Tags with 7 each. The four smallest are Visitor Management (6), Zoom Rooms Account (4), Zoom Rooms Devices (2) and Room Apps (1).

**Smallest tag.** The lone Room Apps operation is `ConfigZoomRoomControllerApps`, which configures Zoom Room Controller apps through `POST /rooms/controller/apps/config`.

**A small tag.** Visitor Management is built around invitations. On `/visitor/invitation`, GET returns visitors by location (`invitationList`) and POST sends an invitation (`createInvitation`). On `/visitor/invitation/{invitationId}`, GET returns details (`getInvitation`), PATCH updates (`updateInvitation`) and DELETE deletes (`deleteInvitation`). Its sixth operation checks a visitor in.

**Inside the largest tag.** Workspaces contains clusters of related calls. Workspace assets account for five of its 33 operations: listing and creating with GET and POST on `/workspaces/assets`, then reading, editing and deleting one asset with GET, PATCH and DELETE on `/workspaces/assets/{assetId}`.